**Conditional `order_by` values on List User Activity**

`order_by` on the Claude API's List User Activity endpoint (Claude Enterprise plan) has values that work only under certain conditions. `last_activity_date` can be used only with `starting_date`. The `chat_cowork_unified_metrics` values can be used only where Chat and Cowork unified is available. When the request has a `project_id` filter, the only supported metrics are `chat_metrics.message_count`, `chat_cowork_unified_metrics.chat.message_count` and `last_activity_date`.

```http
GET /v1/organizations/analytics/users?starting_date=2026-02-01&order_by=last_activity_date
```